**Five misreadings of Access Transparency, corrected**

Eligible Claude Platform organizations can receive, through the Compliance API Activity Feed, an audit record of human access to their covered content by Anthropic personnel. The feature is called Access Transparency, and covered content means prompts and responses sent through the Claude Messages API or Claude Code sessions, subject to eligibility lists and exclusions.

*"Each classifier run shows up in the feed."* It does not. Anthropic's automated safety systems and classifiers keep processing content in normal operation and produce no `anthropic_access` events. Such an event appears only if a human reviewer later views the content.

*"No events means nothing touched my data."* An empty feed supports a narrower statement: no human at Anthropic has viewed the organization's covered content. Automated systems may still have processed it.

*"Enabling it limits what Anthropic staff can open."* The feature is a record. It grants no access and removes none. The customer's agreement with Anthropic and the Usage Policies set the purposes for which personnel may access content, and those purposes are identical with the feature on or off.

*"I need customer-managed encryption keys first."* CMEK is not a prerequisite, although attaching a customer-managed key can turn Access Transparency on. For an organization with CMEK, content that is preserved outside the customer's key for safety reasons produces a separate `cmek_preserve` event on the same feed.

*"My KMS audit log already lists every read."* With CMEK, CloudTrail, Cloud Audit Logs, or Azure Monitor records Anthropic's use of the key. Keys are cached for short periods during operation, however, so one human read does not necessarily leave its own decryption entry.